**Q: I'm new to Bedrock. Can I submit batch jobs or pull usage reports with Anthropic's APIs through the mantle endpoint?**

Those APIs aren't offered there. The `bedrock-mantle` endpoint of Claude in Amazon Bedrock serves the Messages API at `/anthropic/v1/messages`, but five API endpoints are not available on it:

- Message Batches
- Models
- Admin
- Compliance
- Usage and Cost

So a job that calls Message Batches, or a dashboard fed by the Usage and Cost API, cannot be pointed at `bedrock-mantle`. The same goes for code that calls the Models API. Model IDs on this endpoint carry an `anthropic.` prefix, for example `anthropic.claude-opus-5-5` for Claude Opus 5.5.